**Replacing one permission ask with another**

Whether a user-installed Claude Code plugin may substitute its own ask depends on what the existing verdict names. If the verdict is an allow or an unnamed ask, the plugin's ask is stricter and stands. If the existing ask carries `rule`, `hook`, `setting`, `ceiling` (an organization's ask cap on the tool) or a plugin's name, or `e.approver` is `host`, the substitution is held and the person gets a notice. Saving rules offers no way around a hook's ask: a whole-tool rule is not kept, and a narrower saved rule settles nothing meanwhile. The sec-default mod enforces the holding on `tool.check`.